**For Claude on Google Cloud (Anthropic managed), creating a user profile uses my Anthropic API key in the Authorization header like always, doesn't it?**

The header is still `Authorization: Bearer`, but the token comes from Google. For the beta Create User Profile call on Google Cloud (Anthropic managed), get an access token from `gcloud auth application-default print-access-token` and pass it inline:

```bash
curl https://claude.googleapis.com/v1/projects/$ANTHROPIC_GOOGLE_CLOUD_PROJECT/locations/global/claudeOrganization/invoke/v1/user_profiles \
    -H 'Content-Type: application/json' \
    -H 'anthropic-version: 2026-10-21' \
    -H "Authorization: Bearer $(gcloud auth application-default print-access-token)" \
    -d '{"metadata": {}, "name": "Example User"}'
```

The shell runs the `gcloud` command and substitutes its output into the header. `$ANTHROPIC_API_KEY` as the bearer token belongs to the direct Claude API at `api.anthropic.com`.